**Null versus empty in `claude_science_network_allowlist_changed`**

The Compliance API update `claude_science_network_allowlist_changed`, which tracks an organization's network allowlist for the standalone Claude Science desktop app, gives null and `[]` different meanings. Null says that no list is saved, because one was never saved or it was reset, so Claude Science's built-in allowlist applies. An empty array says that a list containing no domains is saved. This entry shows a saved empty list being reset:

```json
{
  "type": "claude_science_network_allowlist_changed",
  "current_value": null,
  "previous_value": []
}
```